**Making the same corrections twice**

A restaurant group's head of people has spent a session in Claude Cowork refining a summary of panel feedback until it reflects how her company judges candidates. She has started a text file of her corrections to paste in next time.

A skill replaces that file. In Claude Cowork, a plugin skill such as `/recruiting-pipeline` from the Human Resources plugin is a starting point that she can customize with her own practices and expertise. She can also save the work she has just done as a skill of her own. One prompt, typed in the same task, offers both routes:

```
Make what we've done in this task so far into a skill, or edit the /recruiting-pipeline skill with my feedback.
```

After a few minutes of conversation, the skill runs with her standards from then on.